**Q: I administer our developers' machines. Can I restrict which API backends Claude Code is allowed to talk to?**

The `allowedProviders` managed setting does that. Claude Code 2.1.285 added it on September 29, 2026, to limit which API providers a machine may use. The providers it covers are:

- Anthropic API
- a custom endpoint
- Bedrock
- Mantle
- Vertex AI
- Foundry
- Claude Platform on AWS
- a Cloud gateway

`allowedProviders` is a managed setting, so it belongs in the configuration that administrators control. For example, an organization that runs Claude Code through Bedrock could use it to limit its machines to that provider. Check machines with `claude --version`, because the setting first appeared in 2.1.285.